Enterprise-managed auth, the Claude feature for authorizing connectors centrally through an identity provider, is open to providers beyond those that Anthropic has named. Any identity provider or Model Context Protocol (MCP) provider can add support for it. The way to do so is to implement the open extension to the MCP authorization spec.